**When was a remote session last modified?**

Each Cowork session that the Compliance API lists through `GET /v1/compliance/apps/sessions/remote` carries two timestamps, both RFC 3339 and both in UTC, in a form such as `2026-01-02T03:04:05.000000Z`. Creation time is in `created_at`. The time of the most recent modification is in `updated_at`. A change to a Claude Tag session's `slack` object, taken alone, does not move that second value.